**I run marketing for a small team and noticed the Profound plugin in the Claude marketplace. I assumed it's only good for looking up numbers one at a time when I ask. Is that all it does?**

No, its listing describes more than one-off lookups. According to the Claude marketplace listing, you can use the Profound plugin to "Build automated reports, alerts, and other workflows to power your marketing data." Reports and alerts are the two uses it names, and "other workflows" leaves the category open. The listing also says the plugin gives Claude direct access to all of your Profound data, which it lists as visibility, citations and AI bot traffic.